After every deployment, a DevOps engineer at a ticketing startup hears the same complaint: agents cannot join sessions that customers started a few minutes earlier. The app keeps its record of which code belongs to which session only in memory, and it checks that record before letting an agent through.

The agents see error `30308`, `Cobrowse code not found`, on the Zoom-hosted agent desk. The cobrowse-sdk troubleshooting guide in the Zoom plugin, a partner-built Claude plugin, lists a fix for this condition. If a Zoom CoBrowse SDK app restarts or uses in-memory state, the guide gives two options. One is to persist the session/PIN mapping. The other is to avoid strict local PIN gating for desk launch, so the app's own PIN check does not decide whether the agent desk opens.

The engineer chooses to persist the mapping so that it outlasts a restart.